`session.error` is the event that a Claude Managed Agents (beta) session emits when a Model Context Protocol (MCP) server is unreachable or rejects the supplied credential. The event includes `mcp_server_name`, which identifies the affected server, and a `retry_status`. The session itself still starts in these cases, so the failure is reported through this event while interaction remains possible.